**How do I get my organization's dollar spend split out by dimension from the Claude platform's Analytics API?**

Call Get Cost By Dimension, one of the endpoints in the beta organization Analytics API on the Claude platform:

```
GET /v1/organizations/analytics/cost
```

It covers a date range, reports cost in USD, and breaks that cost out by dimension. Take care with the path, because a similarly named endpoint exists: `/v1/organizations/analytics/cost_report` is Get Cost Over Time, a separate report that is marked Legacy. The shorter `/cost` path is the by-dimension one. If you want token counts in place of dollars, the matching endpoint is Get Token Usage By Dimension at `GET /v1/organizations/analytics/usage`.